If access to a Program Model is interrupted or suspended, a constrained product approved through Anthropic's Cyber Verification Program still has to be available to its Approved End Customers. The provider builds and runs the product with that in mind, including failover to a Claude model outside the set of Program Models. In the Anthropic Cyber Defender Program Requirements, this duty on Constrained Offerings is named resilience.